The legal plugin's `/review-contract` skill, published by Anthropic in its knowledge-work-plugins repository, takes the position that each party should retain ownership of its own pre-existing intellectual property (IP). Beyond that point, it directs Claude to review who owns IP developed during the engagement, work-for-hire provisions and their scope, and license grants, covering scope, exclusivity, territory and sublicensing rights. Open source considerations and feedback clauses, which grant rights in suggestions or improvements, complete the list.